"We'll attach a key now and swap it out later if we change our minds," says the ticket for a restaurant ordering bot. The key it names is the one that already encrypts the company's Google Cloud Storage bucket, chosen because it exists.

Both halves of the ticket need revising. The bucket is used for customer-owned storage in Enterprise Frontier Safeguards (EFS, in beta), which keeps a Claude workspace's Sealed Safety Data in your own cloud account, and it has its own encryption key. Attaching a customer-managed key to the workspace is a separate action, and it's permanent. The workspace's key should also be different from the bucket's own key.

The developer therefore picks a second key for the workspace and treats that choice as final before attaching it.